**Stopping analysts from plugging in their own model provider**

Several analysts at a market research firm have pointed Claude Desktop at model providers of their own, and one signs in with a personal account. Their administrator wants both habits to end while he keeps editing settings in one central place.

He should deploy `forceLoginOrgUUID`, set to the firm's Claude organization ID, in a machine-level managed profile. Claude Desktop then ignores an inference provider that a user sets up in the app and limits standard Claude Desktop sign-in to that organization. He continues to manage settings in the Enterprise Admin Console.

Devices need updating first. The key requires Claude Desktop 2.37337.0 or later, because earlier versions ignore the admin console when it is set. He should also check the existing profile: if it sets only app-behavior keys, adding `forceLoginOrgUUID` changes which settings apply.